The `properties` field in the variant manifest of Anthropic's Claude for Manufacturing plugin holds whatever the CAD model could compute for a variant. The design-space-explore skill leaves a value absent where the model couldn't compute it and never sets it to zero. Its example is a variant recorded as `mass: 0`, which reads as massless and would win a lower-is-better weight criterion outright, the wrong outcome for a variant nobody could actually measure.